**Q: I keep pasting the same notes about how I scaffold projects and ship releases into my Claude API prompts. It's just me, no team. Is there a tidier way?**

Put those notes in a custom Agent Skill, which is a directory holding a `SKILL.md` file plus any supporting scripts or resources. Skills serve personal work as well as organizational work, and conventions for code generation or deployment are one of the ways individuals use them. Custom document templates and specialized data pipelines are two others.

After you upload the Skill, reference it in the `container` parameter of your Messages API requests, alongside the code execution tool that Skills depend on. Claude then loads the Skill when your request makes it relevant. The code execution container has no network access, so a Skill's scripts cannot call external APIs.